The head of customer success at a subscription business is in a meeting where every proposal for automation is measured by hours saved. She wants a way to argue that savings should not be the only test. Wain Kellum, CEO of Canto, set a clear order of priorities when Anthropic interviewed him for its "Voice of the CEO" series about moving Canto to an agentic operating model, one in which Canto's own agents on Claude perform work such as support tickets and manual finance tasks. Kellum said "the customer experience matters more than efficiency." He stated the failure condition directly: "If we over-optimize for efficiency at the customer's expense, we've failed." By his standard, a change that makes Canto more efficient while costing customers a good experience counts as a failure.